**`"oversized_image": "error"` as a guard for pre-resized images**

`"oversized_image": "error"` is a value of the optional `transformations` field on an image content block in a Claude Messages request. It makes the API reject an image that it would otherwise resize. The setting complements pre-resizing, which keeps coordinates aligned only as long as your pipeline produces the right sizes. A new image source, or a move to a model on another resolution tier, can bring server-side resizing back unnoticed, and this value exposes that drift as an error.

```json
"transformations": { "oversized_image": "error" }
```